Nora, a renewals manager, has a phone reminder every Monday telling her to ask Claude for a pipeline summary. She'd like the summary to be waiting for her instead. A scheduled task in Claude runs a request on a recurring schedule, and setting one up starts with plain language.

She describes the task and says how often it should run. Claude proposes a task, she reviews it, and she clicks Schedule. If no schedule is proposed, she has another way in: open Scheduled, click New task, then choose Create with Claude.

After creating it, Nora should open the task and look at its approval mode. Scheduled tasks have their own, and a new one may be set to act without asking her first.